A research preview MCP tunnel in claude.ai can be identified from its page in **Organization settings > Tunnels** by any of three signs: a **Beta** badge, a **Beta token**, or a missing **Connect tokens** section. The checks for upgrading from research preview come before any upgrade of it. One combination has a specific meaning in Claude Enterprise. No **Connect tokens** section and no banner indicates an organization without access to MCP tunnels, which asks its account team for access and then checks the page again.